"Nothing is kept after a game review finishes," says the draft onboarding guide for a chess-coaching app. The developer who wrote the line was guessing. The app's coach is a stored Claude persona that runs one session per reviewed game, and the team does not self-host it.

The line needs correcting. The coach runs on Claude Managed Agents, a beta feature that requires the header `managed-agents-2026-04-01`. Managed Agents is not eligible for zero data retention (ZDR). There is one exception: self-hosted Managed Agents under Legacy ZDR. Both parts of that phrase matter, and this team's setup is not self-hosted, so the exception does not cover it.

An accurate replacement for the guide would say that the coach is not ZDR-eligible, that its sessions are stateful resources, and that each game review's transcript persists until the team deletes it.